**Can a mounted repository's token change after the session exists? (Managed Agents, Ruby)**

Yes. A GitHub repository mounted into a Claude Managed Agents session is a session resource, and its token can be rotated on that same session. Ruby code needs three values for this: the resource's ID, the session's ID and the new GitHub token. They go to `client.beta.sessions.resources.update`, with the resource ID standing alone in first position and the other two passed by keyword.

```ruby
new_token = "ghp_your_new_github_token"

client.beta.sessions.resources.update(
  repo_resource_id,          # positional: the resource
  session_id: session.id,    # keyword: the session
  authorization_token: new_token
)
```